The session tool runner in the Python, TypeScript and Go SDKs for Claude Managed Agents runs tool calls on the client side. Hand it the complete set of custom tools that this client is responsible for answering. On a cloud environment, never hand it the agent toolset (`agent_toolset_20260401`, the built-in bash, file and web tools). Anthropic already runs the file and bash tools in the session's sandbox, and a runner that held the toolset would execute the sandbox's commands on your own machine too.